# Worked example: what one `behavesAs` field changes

A company routes Claude Desktop on third-party (3P) through an LLM gateway, which serves Claude Sonnet 5 under the alias `acme-claude-sonnet`. The app can't identify a Claude model from that name, so the administrator maps it with `behavesAs`, which requires Claude Desktop 4.29.0 or later:

```json
{
  "inferenceModels": [
    { "name": "acme-claude-sonnet", "behavesAs": "claude-sonnet-5" }
  ]
}
```

**Context window.** Claude Sonnet 5 has a native 1M context window, and new sessions on the alias assume that window. Once a user relaunches the app and opens a new session, the conversation passes 200K tokens without being compacted. The mapping suits only a deployment that accepts requests of that size.

**Effort.** The picker now shows the **Effort** control of Claude Sonnet 5 for the alias. An effort level determines how much thinking Claude puts into each response, and a higher level yields a more thorough answer at the price of more time and more tokens. The configuration sets neither `defaultModelEffort` nor `maxEffort`, so the model starts at Anthropic's recommended level, marked **Recommended**. Had one of those keys set the level, the mark would read **Default**. Versions before 19.28495.1 always show **Default**.

**Turning models off.** Suppose the administrator later adds this key, supported from version 20.10192.0:

```json
{
  "deniedModels": ["claude-sonnet-5"]
}
```

The ID holds only a main version, so it turns off every 5.x Sonnet version. The alias goes too, because its `behavesAs` names a model that is off. The family name `sonnet` would reach further and cover later Sonnet models as well, while a full version such as `claude-opus-5-5` covers just that version under any date or provider prefix.